"Sorry, your account can't use this product" is the error message a developer has drafted for a wedding-planning assistant. It would appear for any planner who fails a qualification check. The assistant is built on Claude and classified as a promptable offering, and the company offers Enterprise Frontier Safeguards (EFS) to its end customers, the planning businesses that subscribe.

The rejection screen isn't required. A promptable offering can serve EFS only to eligible end customers, who have to be eligible when first served, but that limit applies to EFS itself. The offering's other end customers can still be served with standard data retention and human review. The developer can turn the check into a branch: eligible planners get the assistant with EFS, and the rest get the assistant under standard data retention and human review.